**From `user_profile.program_status_updated` to a profile lookup**

`user_profile.program_status_updated` points at a customer without describing that customer's state. This Claude Platform webhook event, used by platforms that offer Enterprise Frontier Safeguards (EFS), names the customer's user profile in `data.user_profile_id` and leaves the EFS status out. For an event whose `data.user_profile_id` is `uprof_011CZkZCu8hGbp5mYRQgUmz9`, the follow-up request is:

```
GET /v1/user_profiles/uprof_011CZkZCu8hGbp5mYRQgUmz9
```

The returned profile holds the current status in `programs.efs` (`Programs.Efs` in C# and Go).